A user interface that builds footnotes by reading `agent.message` events in Claude's Managed Agents will have nothing to render, since those events carry no citations. This holds even when retrieved documents are supplied correctly. Correct supply in Managed Agents means returning the documents from a tool, inside a tool result, as `search_result` blocks, and giving each block `"citations": {"enabled": true}` so that `citations.enabled` is `true`.